**`max_list_cost` is measured at public rates**

`max_list_cost`, the cap in a Claude Managed Agents (beta) session budget, is compared with the session's consumption priced at public list rates. Contracted prices play no part in that comparison. If an organization has negotiated discounts, its sessions still pause when the list-price total reaches the cap, and the amount it is billed at that point might be lower than the cap.